**Tool results and MCP responses in the Managed Agents `auto` evaluation**

Tool results, fetched webpages, MCP server responses and messages between session threads form one category for the Claude Managed Agents `auto` permission policy, under which the server evaluates each tool call. None of them counts as the developer's intent. They are not hidden from the evaluation, however: the server can read them, and the text they contain can influence a decision, including in the direction of allowing a call.